An ongoing conversation on a Claude Fable 5.2 or Claude Mythos 5.2 executor can fail with a 400 error once the advisor tool (beta) points at another model. The advisor's `model` belongs to `tools`, and thinking blocks produced before the change no longer pass the API's prefix check, which looks for edits ahead of each block. New conversations avoid the problem. For an existing one, a beta option discards the affected blocks, though output tokens can rise: send the header `thinking-binding-controls-2026-08-01` and set `thinking.block_binding.prefix_mismatch_behavior` to `"drop_block"`.